**Authenticating a Create a Memory call on Google Cloud (Anthropic managed)**

*New to this. I have an Anthropic API key in my environment, so I assume that's the bearer token when I create a memory through Google Cloud too?*

That key belongs to the direct Claude API example, which sends `Authorization: Bearer $ANTHROPIC_API_KEY` to `api.anthropic.com`. Anthropic's example for Google Cloud (Anthropic managed) uses a Google access token, obtained from the gcloud command-line tool:

```bash
-H "Authorization: Bearer $(gcloud auth application-default print-access-token)"
```

The header name and the `Bearer` scheme are the same in both cases, and only the credential changes. Keep the double quotes, so that the shell runs the `gcloud` command and inserts the token it prints. This applies to the beta Create a Memory endpoint, `POST /v1/memory_stores/{memory_store_id}/memories`, when reached at `claude.googleapis.com`.